**Worked Example: Authenticating an AI Assistant Bot in Zoom Team Chat**

Suppose a team wants a Zoom Team Chat assistant that answers a slash command such as `/ask What's the weather?` with a reply from an LLM. The API Selection Guide in the Zoom Plugin recommends the Chatbot API for this job, since it lists slash commands and LLM integration (Claude, GPT and others) among that API's uses, along with interactive chatbots, cards, buttons and forms, responses to clicks and form submissions, and scheduled notifications.

With the Chatbot API the reply appears from the bot. It may include buttons, forms, dropdowns and images, and user interactions reach the bot through webhooks. Plain text and markdown work here just as they do in the Team Chat API, Zoom's interface for posting as a user. Images are available in both, though rich in the Chatbot API and basic in the Team Chat API.

The bot obtains its token with no user interaction. It base64-encodes `CLIENT_ID:CLIENT_SECRET`, places the result in an `Authorization: Basic` header, and posts `grant_type=client_credentials` to the token URL:

```javascript
const credentials = Buffer.from(`${CLIENT_ID}:${CLIENT_SECRET}`).toString('base64');
const response = await fetch('https://zoom.us/oauth/token', {
  method: 'POST',
  headers: { 'Authorization': `Basic ${credentials}` },
  body: 'grant_type=client_credentials'
});

const { access_token } = await response.json();
```

The returned `access_token` then serves as the Bearer token for `POST https://api.zoom.us/v2/im/chat/messages`, which is where bot messages are sent. This Client Credentials grant goes with the `imchat:bot` scope, which is added automatically, and messages are formatted as rich cards with components.